**One required parameter and one restricted optional parameter**

Suppose a tool for Claude always needs a place, and may also take a temperature unit limited to two values. In the Claude API, the JSON Schema under `input_schema` expresses this: listing a property in `required` makes it mandatory, omitting it leaves it optional, and `enum` fixes the allowed values. The result, in JSON, is the `get_weather` tool:

```json
{
  "name": "get_weather",
  "description": "Get the current weather in a given location",
  "input_schema": {
    "type": "object",
    "properties": {
      "location": {
        "type": "string",
        "description": "The city and state, e.g. San Francisco, CA"
      },
      "unit": {
        "type": "string",
        "enum": ["celsius", "fahrenheit"],
        "description": "The unit of temperature, either 'celsius' or 'fahrenheit'"
      }
    },
    "required": ["location"]
  }
}
```